**Porting a Claude token count to Microsoft Foundry: authentication**

A token-counting script for Claude that authenticates with `Authorization: Bearer` needs a different credential line when it moves to Microsoft Foundry. The content type and version headers stay, while the bearer header is replaced by one that carries the Foundry key directly:

```
Content-Type: application/json
anthropic-version: 2026-10-21
api-key: $ANTHROPIC_FOUNDRY_API_KEY
```

The header that identifies the caller to Foundry when counting a Message's input tokens is therefore `api-key`, filled from `$ANTHROPIC_FOUNDRY_API_KEY`.